When most of a Claude API bill comes from thinking and tool calls, and eval scores sit above the required bar, some capability can be traded for lower cost. That trade is always direct, so move a single notch, rerun the eval, and only then consider another. Switching to a lower model tier is the second step, followed by a fresh sweep of settings on that tier. The first step is reducing effort, as in `"output_config": {"effort": "medium"}`.